**A change lost badly on our eval. A teammate says calling it "measured" makes it look like a recommendation. Who's right?**

The tag is correct as *measured*. In a measured latency search for a Claude API workload (many changes compared on one eval), that tag records whether the change has met the eval. It does not record whether the change won. The verdict lives in the Status column of the options table, which has one row per lever, and for this change the status reads "dropped". A dropped change, a can't-tell change and a kept change all become *measured* once they have met the eval. Until then, any of the three is tagged *quality not checked*, and a change with the status "not tried" is *proposed*.